**`--callback-url` in the MCP Inspector**

`--callback-url` changes the OAuth redirect URI used by the MCP Inspector, a tool for testing Model Context Protocol (MCP) servers. The redirect URI is where the browser returns with the authorization code after the user logs in. Without the flag, the Inspector uses `http://127.0.0.1:6276/oauth/callback`. Any replacement must be a loopback address. The URI in use has to be listed in the client metadata document's `redirect_uris`, or registered for a pre-registered client.